Omnisend MCP supports asking questions about marketing performance, according to its listing in the Claude marketplace. The listing gives three questions that a user can put to Claude about their Omnisend marketing: what is working, where customers drop off, and what to improve next. Two of them concern current results, and the last concerns the next change to make.